**Q: I've already claimed the work for a self-hosted Managed Agents session and only want to execute its tool calls. What do I call, and can it run calls in parallel?**

Use the session tool runner: `client.beta.sessions.events.tool_runner()` in Python, `client.beta.sessions.events.toolRunner()` in TypeScript, or `client.Beta.Sessions.Events.NewToolRunner()` in Go. It runs tool calls for a single session, given the session ID and a tool list, which you pass as `tools` (Go: `Tools`).

For concurrency, it takes the same `max_concurrent_calls` option as `EnvironmentWorker`, the end-to-end worker helper. TypeScript names it `maxConcurrentCalls` and Go `MaxConcurrentCalls`. The option sets how many of a session's tool calls can run at the same time and defaults to 1. With a higher value, your tools must be safe to call concurrently. Managed Agents is in beta.